Rotating the key material that protects an Anthropic Workspace is done on the cloud KMS, by rotating the underlying key there. Swapping in a different key on the Workspace is not an option, because an attached customer-managed encryption key can be neither detached nor replaced. The field that records the attachment is write-once and keeps its value through a rotation; the Anthropic Terraform provider exposes it as `external_key_id`.